`ZM_RTMS_CLIENT` and `ZM_RTMS_SECRET` are the two required authentication environment variables for the SDK of Zoom Realtime Media Streams (RTMS), Zoom's service for live meeting media. The `zoom-rtms` skill, part of the partner-built Zoom plugin in the GitHub repository anthropics/knowledge-work-plugins, lists both. `ZM_RTMS_CLIENT` holds the Zoom OAuth Client ID, and `ZM_RTMS_SECRET` holds the Zoom OAuth Client Secret.

```bash
# Required - Authentication
ZM_RTMS_CLIENT=your_client_id          # Zoom OAuth Client ID
ZM_RTMS_SECRET=your_client_secret      # Zoom OAuth Client Secret
```